**Default auto-update values for Claude Code plugin marketplaces**

The marketplace auto-update default is what Claude Code uses when neither the marketplace's `extraKnownMarketplaces` settings entry nor its `known_marketplaces.json` entry sets `autoUpdate`.

| Marketplace | Default |
| :- | :- |
| Anthropic's official marketplaces, such as `claude-plugins-official` | On |
| `knowledge-work-plugins` | Off |
| `first-party-plugins` | Off |
| Marketplaces added from claude.ai | On |
| Most other marketplaces | Off |